**Can an operator cut down how much MCP output gets kept? Our agents call a reporting tool that returns bulky results, and I run the self-hosted Claude Managed Agents server.**

Yes. The value to change is `mcp.max_result_bytes`, found in the MCP server settings. It governs how much of a Model Context Protocol (MCP) tool result your self-hosted server stores, and a lower value means less is stored. The most the server will hold for a result is 8 MiB.

Two related behaviors are worth knowing while you tune it. A response larger than 8 MiB is refused outright, so the model reads an error where the result would have been. Long results are also shortened, which means the model might read only part of what was stored.